# Design decision: hardcoded workflows or skills, as OffDeal faced it

The investment bank OffDeal has organized its AI work in two ways, and Anthropic's case study describes how each behaved at the firm.

**Option A: one dedicated workflow per task.** Before adopting the Claude Agent SDK, OffDeal kept separate agentic workflows for jobs such as seller lists, buyer lists and confidential investment memorandums. The best way to solve each problem had to be defined in advance. CEO Ori Eldarov said the models "did very poorly" on problems outside the predefined instructions. A workflow also broke whenever the standard operating procedure behind it changed.

**Option B: skills for one agent.** OffDeal now builds "skills," its name for modular capabilities written as self-contained instructions. Archie, the firm's general-purpose agent on the Claude Agent SDK, can combine them and apply them flexibly.

Three questions separate the options in OffDeal's experience.

1. *Is the work fully predictable?* Option A failed on unplanned problems, while skills are not tied to one hardcoded workflow.
2. *Who can build a capability?* Skills opened iteration to non-engineers. OffDeal had 5 engineers and 4 bankers at the time, and Eldarov thought it the only investment bank in the world with more engineers than bankers. Still, a banker built the branded presentation skill by teaching Claude the firm's design system: fonts, margins, indentation and 20 slide templates.
3. *Who can use the result?* "End-to-end, no engineering was required, and now every banker on the team can use it," Eldarov said.

Eldarov reported that hundreds of decks followed. Each takes about an hour with Archie, against the 30 to 40 hours that a traditional team would spend.